Which keyword arguments need renaming when a Text Completions call becomes a Messages call in the `anthropic` Python SDK? Of the two that control where output ends, one is renamed and one is copied across. The stop sequences are passed to `client.messages.create()` under the same keyword that `client.completions.create()` used in 0.x. The token limit gets a shorter name. The port is required for 1.x because Text Completions is removed there.

| `client.completions.create()` | `client.messages.create()` |
|---|---|
| `max_tokens_to_sample=` | `max_tokens=` |
| `stop_sequences=` | `stop_sequences=` |